**We've been holding `tool_choice` constant on every Claude API call because we assumed changing it would throw away our big cached system prompt. Necessary?**

Not for the system prompt's sake. Prompt caching has separate tiers for tools, system and messages, and `tool_choice` affects only the last. You can vary it per request and the cached tools and system prompt remain valid. Changes to images and to message content behave the same way: they invalidate the messages cache and leave the other two alone.

The cost that remains is the messages tier itself. In a long multi-turn conversation with cached history, changing `tool_choice` still invalidates that cached history, so weigh it there.